A pharmacy chain's developer is building a refill-question assistant on Claude in Microsoft Foundry, and it will process protected health information (PHI). He knows that the Azure subscription needs something turned on for health data. He earlier asked the company's Microsoft seller about retention settings, so he drafts this request to the same person.

This request has a different recipient. The HIPAA configuration, which must be enabled on the Azure subscription for HIPAA readiness, is requested through the Anthropic account team. Retention questions and legacy zero data retention requests can go to either the Anthropic account team or the Microsoft seller, but the Anthropic account team is the named route for the HIPAA configuration.

For the requirements and the list of covered features, he reads Anthropic's HIPAA Implementation Guide, found at https://trust.anthropic.com/resources.